**Will I have to redeploy my Inference hooks server every time Anthropic adds a field?**

Not if it is written tolerantly. The Inference hooks protocol, used by Claude Enterprise organizations, grows without breaking correctly written servers. Your AI security server should read the fields it knows, skip the others, and never reject a request because a field or block type is unfamiliar.

One place needs care. A tool's arguments in `input` are not protocol fields, so unfamiliar keys there are content to inspect. If your scanner discards unrecognized keys everywhere, it will miss those arguments. Apply the skip rule to the protocol structure and scan everything inside `input`.